**Troubleshooting: Claude's calls to a file upload tool don't arrive or don't declare `upload`**

**Applies to:** remote MCP servers added to Claude from the Connectors Directory that serve revision 2026-07-28 and use the experimental `io.modelcontextprotocol/files` extension.

**Symptom:** calls that set the file argument (the argument marked with `x-mcp-file`) never reach the server, or reach it without declaring `upload`.

**Check the file object's shape.** Claude might not recognize an edited schema. The expected properties are:

- `id`: string, `minLength` 1, `maxLength` 128
- `name`: string
- `mimeType`: string
- `size`: integer, `minimum` 0
- `digest`: object with `algorithm` (const `"sha-256"`) and a string `value`, both required

The object's own list is `"required": ["id", "mimeType", "size"]`. Restore both parts if they differ.

**Check how the object is wrapped.** Three variations work, provided that `x-mcp-file` sits on the file object itself. An optional file is an `anyOf` of the file object and `{"type": "null"}`. Several files are an array that has the file object as its `items`. A server that verifies the digest can add `digest` to the file object's `required`. If the marker is on the array or beside the `anyOf`, move it onto the file object.

**Check the root of `inputSchema`.** When `x-mcp-file`, `allOf`, `anyOf` or `oneOf` appears at the root, calls of the tool might not get through to the server. Further root keywords, `patternProperties` among them, can halt file transfers.

**Check the tool list.** A server shouldn't hide the tool when a `tools/list` request doesn't declare the extension. Any account that is shown the tool should find it in every `tools/list` response. The place to test for support is each `tools/call`, whose `params._meta` declares `upload`, `download`, both or neither.